Resending the whole conversation and starting a new thread is how an application recovers when the Claude API can't find its message thread. Message threads, in beta, let later requests send only new messages, but they are best-effort and short-lived, so the application needs a copy of the conversation on its side. The signal to resend is a 404 error whose `error.details.error_code` equals `thread_not_found`.